**`CLAUDE_CODE_PERFORCE_MODE`**

`CLAUDE_CODE_PERFORCE_MODE` is an environment variable introduced in version 2.1.98 of Claude Code, Anthropic's terminal coding agent. When it is set, three file-changing tools, Edit, Write and NotebookEdit, fail on read-only files rather than silently overwriting them. The failure comes with a hint pointing to this command:

```
p4 edit
```